A seat calendar, a coach order and a station board are among the Indian Railways views that can appear as cards in a Claude conversation. Other cards show a live train on its route, the trains running between stations, and the user's own trip. The connector that displays these six kinds of card is RailCore.